The tax-prep skill in Anthropic's small-business plugin does US federal tax math only. It therefore tells Claude to read `Country` from the `## Business context` block before Step 1, the step that closes the books. If the business is not in the US, Claude is to say so in one line, run Step 1, and hand the owner the closed-books packet for their accountant in place of a US estimate or 1099 list. The US calculation is not run.